**Frontend Design plugin (`frontend-design`)**

The Frontend Design plugin, whose folder is named `frontend-design`, is one of Anthropic's own plugins for Claude. It sits under `/plugins` in the `claude-plugins-official` GitHub repository, and that folder is reserved for internal plugins that Anthropic develops and maintains. The plugin's README describes its job in one line: it "Generates distinctive, production-grade frontend interfaces that avoid generic AI aesthetics." The same repository also serves as the `claude-plugins-official` marketplace for Claude Code.